**Which ID do I join on to match a flagged message's sender to our credential inventory?** Claude Platform, mixed credentials.

Branch on the `actor` type, because the credential that sent the message determines both the type and its ID field in a Safety Cases API (beta) read:

- **Workspace key:** `api_actor`, join on `api_key_id`.
- **Service account:** `service_account_actor`, join on `service_account_id`.
- **Personal key or a user's sign-in:** `user_actor`, which has the account's `user_id` and `email_address`.

For a `user_actor`, prefer `user_id`. The `email_address` is always `null` if your organization has no parent organization, and it can be `null` in other organizations too. Allow for rows with no match, since `actor` itself is `null` when Anthropic recorded no sender.